Jun, a designer who codes, wants to adjust the layout of a Zoom App in an ordinary browser tab without opening Zoom for every tweak.

The Debugging Guide in the Zoom plugin for Claude describes a fallback called browser preview mode. The app calls `zoomSdk.config` inside a try block. Success means it is running in Zoom. If the call throws, the catch block renders the interface with mock meeting and user data.

```javascript
import zoomSdk from '@zoom/appssdk';

let isInZoom = false;

async function init() {
  try {
    const config = await zoomSdk.config({
      capabilities: ['getMeetingContext', 'getUserContext'],
      version: '0.16'
    });
    isInZoom = true;
    initZoomApp(config);
  } catch (error) {
    isInZoom = false;
    initBrowserPreview();
  }
}

function initBrowserPreview() {
  const mockMeeting = { meetingID: '123456789', meetingTopic: 'Test Meeting' };
  const mockUser = { screenName: 'Dev User', role: 'host' };
  renderApp(mockMeeting, mockUser);
  console.log('Running in browser preview mode');
}
```

In Jun's browser tab, `renderApp` receives the sample meeting and the sample host, so the layout can be tested outside Zoom.